Delegation, part of the 4D framework referenced in Claude Academy's AI Capabilities and Limitations course, depends on understanding that an AI model's knowledge is uneven. The course calls this unevenness core to Delegation. Knowing where the model is well-stocked and where it is thin helps with a three-way choice: hand the task off to the model, supply the context yourself, or go elsewhere.